**Can I push the Agent Proxy key to the VM with my cloud's run-command feature, or pipe it through `sudo tee`? That's how I place most secrets.**

Use neither. The key for the self-hosted Agent Proxy (public beta, for Claude Code self-hosted runners) belongs in one place: a file on the proxy's VM that only the proxy's account can read. You write it there yourself, from your own terminal outside any Claude Code session, by typing or pasting it into a prompt that reads without echo.

Avoid all of these:

- Putting the key on a command line or in chat.
- Sending it with a cloud run-command service or `tee`.
- Typing it into a `sudo` or SSH password prompt.
- Turning on `set -x` or any other tracing in the shell or script that reads it.

Confirm the destination VM and file path before issuing the key.